Yesterday Claude pulled inventory numbers for warehouse coordinator Grace in her team's Slack channel. Today she asked the same thing in a direct message with `@Claude` and got an HTTP 403.

With Claude Tag's federated agent access, the reason she sees starts with the first line below, or is the second, which has the same meaning:

```text
request blocked: federated connections work only in agent sessions
request blocked: this credential only works in channel sessions, not personal ones
```

Either one tells her the request came from a personal session. A direct message runs under her own account, while federated connections need an agent session, such as a channel, where Claude acts under the organization's agent identity.

Grace fixes it by returning to a channel where the connection applies and asking there. An admin has no setting to enable it in direct messages.